Zoom RTMS is backend-first media ingestion, according to the RTMS 5-Minute Preflight Runbook in the partner-built Zoom plugin of anthropics/knowledge-work-plugins. A frontend is optional in this architecture. Where one exists, it should consume what the backend outputs, over WebSocket, SSE or a similar channel. The runbook makes this its first check and says that an implementation built on the assumption of frontend-only RTMS behavior should be redesigned before anything else is done.